What counts as proof that a Claude Enterprise MCP tunnel is working? Anthropic accepting the connect token isn't enough, because that acceptance, logged by `tunnel-client` as `relay authenticated`, leaves open whether the connection is current and whether the domain and certificate are right. Proof takes a test tool call that your MCP server answers with `200` or `202` at the time of the request. You confirm it in the `mcp-proxy` log, on the `request completed` line that has the connector's hostname in `request_host` and the response in `status`. On a research preview tunnel, this applies from release 3.0.0.